# Leaving a tool call to the normal permission flow

Sometimes a hook script in Claude Code examines a command, finds nothing to object to, and should step aside. A script built to block `rm -rf` is in that position when it sees `rm file.txt`. Stepping aside neither blocks the call nor grants it permission, because the usual permission flow still handles it afterward. A `PreToolUse` hook signals this lack of a decision by writing no output and finishing with exit code 0, which in Bash or PowerShell is a bare `exit 0`.